An error from the Claude Messages API signals that the request could not be processed. It comes with an HTTP status code in the 4xx or 5xx range, and the response holds error details. The `stop_reason` field is a separate mechanism that belongs to successful responses. It is part of the response body, it arrives together with a message, and it records why generation ended normally. A refusal shows the difference: safety classifiers return `stop_reason` `refusal` in an ordinary HTTP 200 response, which is not an error.